November 30, 2026 is the removal date that the Claude Code 2.1.316 changelog gives for a feature it marked deprecated as of October 30, 2026. After that date, a fast mode request on Opus 4.8 gets an error, with no fallback to the standard Opus 4.8 model. Keeping the speedup means moving to Opus 5.5, the changelog says. The feature in question is fast mode for Opus 4.8.